**Questions and answers on the Nutrient DWS plugin**

*Where is Nutrient DWS listed, and what is it for?*
It appears among the plugins on the Claude marketplace, at claude.com/marketplace/plugins/nutrient-dws. According to that listing, users working in Claude Desktop can use it to process, sign, redact, and transform documents with Nutrient.

*How many tools does the extension provide?*
The listing names five:

- `document_processor`
- `document_signer`
- `ai_redactor`
- `check_credits`
- `sandbox_file_tree`

*Do the tool names match the activities in the plugin's description?*
Three of them echo its verbs. The name `document_processor` echoes "process", `document_signer` echoes "sign", and `ai_redactor` echoes "redact". The remaining two, `check_credits` and `sandbox_file_tree`, are not named after any of the four verbs, and no tool has "transform" in its name.

*How is authorization handled?*
Nutrient DWS uses OAuth, a protocol for authorizing an application's access to a service. The extension opens a browser for the OAuth step.

*When does that browser open?*
The trigger is the first request that uses the Nutrient API. A user who sees a browser open after making such a request from Claude Desktop, for example when first asking for work on a document, is seeing the OAuth behavior that the Nutrient DWS listing describes.